The partial-save response from an Admin API workspace request says that some of the request's changes might have been saved and others not. It can come up when you manage customer-owned storage under Enterprise Frontier Safeguards (beta). Read its message, carry out any step it asks for, and then send the identical request once more. Whatever was saved the first time isn't repeated. A create request that returns `workspace_created_incomplete` is different and must not be resent.